The MCP Interceptors Working Group is a working group of the Model Context Protocol (MCP) project. Its mission is to standardize how context operations are intercepted, validated, and transformed at key points in the agentic lifecycle. Context operations include MCP-defined ones such as tool invocations, resource access, prompt handling, sampling, and elicitation, plus any other operation that shapes an agent's context, including LLM completions and custom application-specific workflows. Its initial charter is dated 2026-04-21.